**`not_available`: the starting point for a plugin created through the API**

`not_available` is the default installation setting of a plugin marketplace in a Claude Enterprise organization unless someone has set a different default. Installation settings control who can use an organization-owned plugin. A plugin created through the Plugins API inherits its marketplace's default. Choosing a served version is a separate matter, and serving a version does not make the plugin available to members.